`session.error` is the event that a failed repository clone produces in self-hosted Claude Managed Agents, and it names the cause to fix. Look for it in the session whenever a repository is absent from the sandbox. If the session has no error and the sandbox image is one you build yourself, verify that the image runs `cma-with-repositories`, which clones the session's repositories, before it runs the worker.